**Claude Mythos 5.1, conversations that stall for 10 to 15 minutes. Cheapest way to avoid cache misses?**

Usually the default 5-minute prompt cache TTL (time to live) plus keep-alives. A keep-alive re-sends the previous request with `max_tokens: 0` and `stream` off shortly before expiry. It refreshes the entry and bills only a cache read. For pauses of 5 to 60 minutes on Claude Mythos 5.1, Claude Mythos 5.2, Claude Fable 5.1 and Claude Fable 5.2, that generally costs less than the 2× write price of the 1-hour TTL.

The advantage holds at these models' prices unless pauses regularly approach an hour, so your 10 to 15 minutes are comfortably inside it. Requests that use structured outputs or run in Message Batches can't take this form and should use the 1-hour TTL.